A backend developer keeps her team's preferred Claude Code configuration in a JSON file in the repository and wants her GitHub Actions job to use it. A colleague on a smaller project would rather keep everything inside the workflow file.

The Claude Code Base Action (`anthropics/claude-code-base-action`), which runs Claude Code inside GitHub Actions workflows, serves both of them through one input, `settings`. That input accepts either a path to a JSON settings file or the JSON itself as an inline string.

She passes the path:

```yaml
- uses: anthropics/claude-code-base-action@beta
  with:
    prompt: "Your prompt here"
    settings: "path/to/settings.json"
    anthropic_api_key: ${{ secrets.ANTHROPIC_API_KEY }}
```

He writes the JSON directly in the step's `with` block:

```yaml
settings: |
  {
    "env": {
      "DEBUG": "true"
    }
  }
```